**One message type per role in the Anthropic SDKs**

Earlier Anthropic SDK versions described user, assistant and system messages for the Claude API with a single type. Starting with the versions that send API version `2026-10-21` (C# 13.0.0, for instance), each role has its own: `UserMessageParam`, `AssistantMessageParam` or `SystemMessageParam`. Together they form the union named `MessageParam`. On the beta side, `BetaUserMessageParam`, `BetaAssistantMessageParam` and `BetaSystemMessageParam` make up `BetaMessageParam`. Fields and values in the outgoing requests are unaffected by this reorganization.